**An overnight job that waited for a yes**

A data engineer named Hana has Claude Code run a recurring job that calls her `nightly-report` skill. One morning she found no report: the job had stopped at a permission question that nobody was awake to answer.

Claude Code 2.1.325 (November 13, 2026) changed scheduled tasks and `/loop` to ask before running a skill that declares `allowed-tools` or hooks. Hana's skill declares `allowed-tools`, so it falls under the change.

To let such a skill run unattended, add a `Skill(name)` rule to `permissions.allow`, with the skill's name in the parentheses. For Hana the entry is `Skill(nightly-report)`. With that rule in the allow list, her scheduled task or `/loop` can run the skill without waiting for her approval.